**Two sessions edited the same page**

Two product managers each run a TypeScript Agent SDK session against the same hosted roadmap page. Dana's update fails because a colleague's session published a newer version minutes earlier, and she wonders whether to make every publish overwrite.

She shouldn't. When a publish through the `Artifact` tool hits such a conflict, the failed call returns the newer content. Claude merges its changes onto that content, or re-reads the artifact, and publishes again. The `force` field is a last-resort overwrite that discards the version the other session published, and it belongs only in cases where the user explicitly asks to discard that version:

```json
{
  "file_path": "roadmap.html",
  "url": "<URL of the existing artifact>",
  "force": true
}
```

The tool is off by default in Agent SDK sessions, and API-key sessions don't meet the artifacts availability conditions for publishing.